**Onboarding letter: why our image feature counts Claude tokens first**

Welcome to the team. Your first project touches the step that runs ahead of every image request we send to Claude, so here is the background.

That step calls `messages/count_tokens`, the Claude API method that tells us how many input tokens a request holds before we send it. An early count helps us stay on top of rate limits and costs, pick the model a request should go to, and fit a prompt to a chosen length.

You will notice that our Python SDK code never passes an image link to the counter. Token counting rejects `url` image sources, so we download the file and encode it:

```python
import base64
import httpx2

image_url = "https://platform.claude.com/docs/images/vision-example.jpg"
image_data = base64.standard_b64encode(httpx2.get(image_url).content).decode("utf-8")

block = {
    "type": "image",
    "source": {"type": "base64", "media_type": "image/jpeg", "data": image_data},
}
```

Sent to `client.messages.count_tokens` with the text "Describe this image" and `model="claude-opus-5-6"`, this sample JPEG comes to 1028 input tokens.

A count can also fail on purpose. If an embedded image block sets `"oversized_image": "error"`, the counting endpoint rejects it just as the Messages API would, so we see that rejection at count time.

As for maturity, token counting has stable status and is eligible for zero data retention (ZDR), with restrictions for Covered Models. It is also stable outside the Claude API: on Microsoft Foundry, Claude Platform on AWS, Amazon Bedrock, and both the Anthropic managed and Google managed forms of Claude Models on Google Cloud. Should you work on Amazon Bedrock's bedrock-runtime, use Amazon Bedrock's `CountTokens` API.